At a car dealership, salespeople query an app that sends the Claude API a long inventory guide with every question. Dmitri, its developer, sees cheap requests all through the busy morning. After a quiet stretch at lunch, one request is charged for storing the guide again.

This is how expiry works in prompt caching. The cached text, called the prefix, runs from the start of the request through the block marked with `cache_control`. With default settings, the cache expires five minutes after the start of the most recent request that used it, and each read restarts the five minutes.

If a request writes the cache at 11:00 and others with the same prefix start at 11:04 and 11:08, both read it. Should the next one start at 11:20, more than five minutes have passed, so that request writes the prefix to the cache again.